A 404 response on a Claude Managed Agents stream URL has three possible causes: the path is wrong, an ID in it is wrong, or the request carries no managed-agents beta header at all. The thread endpoints are beta-gated, so they don't exist for a request lacking the header (`managed-agents-2026-04-01`). On paths, note that a thread stream is `GET /v1/sessions/{session_id}/threads/{thread_id}/stream`, and there is no `/threads/{thread_id}/events/stream` endpoint.